**What does the tool runner do with a cut-off text reply?**

*Suppose Claude's plain text answer gets truncated while I'm using the tool runner in the Anthropic Python SDK. Where does the partial answer end up? Is there some special object I should look for?*

There is no special object. In the beta tool runner, `client.beta.messages.tool_runner(...)`, a truncated text answer is simply the final message. When you stream with `stream=True`, you read it as you read any other turn, through `stream.get_final_message()`.

If you mirror the conversation into your own history, append that message as the assistant turn and then check its `stop_reason`. On any value other than `tool_use` or `pause_turn`, end the loop and don't call `runner.generate_tool_call_response()`, because that method executes tools.